Two data handling questions have the same answer for the reasoning that Claude produces between tool calls: both zero data retention and HIPAA show the status Eligible. Only the first comes with a condition, which is that Covered Models are subject to restrictions under zero data retention. These statuses are tied to one endpoint, `/v1/messages`. The Claude Platform feature in question is called interleaved thinking.